**Comparing pushed commits and starting sessions at claude.ai/code**

Starting a new Remote Control session at claude.ai/code became a two-step choice on December 9, 2026, with Claude Code 2.1.341: first the computer, then a folder on it. That release also added a way to see how a session's pushed commits differ from another GitHub branch. To use it, open the session's Changes pane and choose "Compare against".